**Creating Zoom meetings eight at a time**

Eight jobs per batch, handled in parallel, is the default in the Zoom plugin's distributed meeting fallback architecture example for bulk meeting creation. While the circuit breaker refuses calls, each job goes back via `retryLater(job, 30_000)`. When calls are allowed, a job needs a rate-limiter token, and a created meeting leads to a recorded success and an ack. A failed job counts against the breaker and returns with `attempts + 1` after an exponential delay with jitter:

```ts
const delay = backoff(job.attempts, 500, 60_000);
await queue.retryLater({ ...job, attempts: job.attempts + 1 }, delay);
```

The loop is `runCreateWorker(queue, deps, concurrency = 8)`.